**Getting the research analyst running on `http://localhost:3000`**

Before the browser research analyst can be opened at `http://localhost:3000`, its `.env` file needs two IDs, `CLAUDE_AGENT_ID` and `CLAUDE_ENVIRONMENT_ID`, which `npm run setup` prints. That file is created first with `cp .env.example .env`, at which point Anthropic auth is added, and `npm install` comes next. The final command, `npm run dev`, starts the server. Node must be at least version 22.9 and `@anthropic-ai/sdk` at least 1.0. This sequence is the setup checklist of the Chat SDK × Claude Managed Agents quickstart.